Claude Code was adopted by the majority of engineers at Bubble, the no-code app development platform, and Anthropic's case study says all new hires are now onboarded to it on day one. The case study also reports a change in onboarding itself: bringing new engineers and contractors up to speed on an unfamiliar codebase became meaningfully faster.